**Q: If a Claude API stream fails partway through, I can still catch the SDK's status-specific error class like I do for normal requests, can't I?**

You can't. An `error` event in a stream arrives after the server has already sent a 200 response, so in the Claude SDKs it never gets the class for a status or the class for an error code. The CLAUDE.md contributor file of anthropics/anthropic-sdk-typescript lists this among the rules the SDKs share, and it says to tell such failures apart by the `error.type` in the event. In the TypeScript SDK, `@anthropic-ai/sdk`, an error event in a stream throws a plain `APIError` with no status.